The scripts of clinical-trial-forecast, a skill from the anthropics/life-sciences GitHub repository that runs in Claude Science and estimates whether a registered trial will meet its goal, save their files in the user's run folder. Those files are plain and unencrypted. The run folder is the directory a user creates for one trial, for example `~/trial-forecast`, with `uploads/` for source files and `outputs/` for what the run produces.